A data analyst who works mostly in Python has a fresh laptop and wants to score the summaries in Anthropic's claude-cookbooks summarization guide. He wonders what has to be on the machine before the tests will start. The evaluation suite runs on Promptfoo, an evaluation tool, and using Promptfoo requires node.js and npm to be installed on the system. The guide links to installation instructions at https://docs.npmjs.com/downloading-and-installing-node-js-and-npm.

With both in place, he has two options: install Promptfoo using npm, or run it directly using npx. The summarization guide takes the second route, so its commands start with `npx`, as in the one that displays results:

```
npx promptfoo@latest view
```